The writing-hookify-rules skill of the hookify plugin (anthropics/claude-plugins-official) recommends leaving patterns unquoted in a rule's YAML frontmatter, the settings block at the top of the rule file. The reason is escaping: in a quoted YAML string such as `"pattern"`, backslashes must be doubled, so the whitespace class is written `\\s`. Without quotes, it works as typed:

```yaml
pattern: \s
```